`import.meta.url` is the starting point for script-relative paths in ES module TypeScript code, including code that reads local files for the Claude API. Passing it through `fileURLToPath` and `path.dirname` yields the directory of the script. For reads relative to the current working directory (cwd), no derivation is needed: a bare relative path goes straight to `fs.readFileSync`.

```typescript
// Script-relative
const here = path.dirname(fileURLToPath(import.meta.url));

// cwd-relative
const data = fs.readFileSync("./sample.png");
```